**Decision guide: changing something mid-session without losing the Claude prompt cache**

The Claude API caches prompts at set breakpoints: it stores the context up to a breakpoint and looks for a match among earlier cache entries. Since a cached token is cheaper than a base input token, Anthropic's April 2, 2026 article on agent harness design advised building the harness (the loop, tools, context management and guardrails around the model) so that cache hits are as frequent as possible. The cases below apply its principles to changes that a developer might want to make during a session.

**The instructions need an update.** Do not edit the prompt. Append a `<system-reminder>` in the messages. The article calls this principle "messages for updates."

**A cheaper model is needed for part of the work.** Keep the session on its current model and use a subagent, which works on a specific task in a fresh context window. Caches are model-specific, so switching models during a session breaks them.

**Claude needs a tool that it does not have yet.** Tools sit in the cached prefix of the request, and adding or removing one invalidates it. For dynamic discovery, use tool search, which appends without breaking the cache.

**A piece of content needs a place in the request.** Ask whether it stays the same from turn to turn. Under "static first, dynamic last," stable content such as the system prompt and tools goes first, and changing content follows it.